Three different clues have turned up in the logs of a museum tour-guide app, and its developer must pick one to wire into alerts about discarded reasoning. The app runs on Claude Sonnet 5.5, a model with preserved thinking, where a replayed `thinking` block fails a check if the history before it was edited.

The Claude API reports such a break in three places, ranked by reliability:

1. `input_transformations` in the response body, sent under the beta header `thinking-binding-controls-2026-08-01`. This is the contract, and the alert should read it.
2. The `anthropic-thinking-prefix-mismatch` response header. Anthropic has not published it and it may change or stop without notice, so it is used only when present.
3. The 400 error text, returned when `prefix_mismatch_behavior` is `"error"`.

None of the three names the line of code that made the edit; a diff of consecutive requests shows what changed.